Pulling DV360 reports and managing budgets, pacing, targeting, channels and keyword lists are tasks that one Claude marketplace listing says a user can do in Claude. DV360 is short for Display & Video 360. The listing credits these management and reporting functions to Markifact's Display & Video 360 MCP, offered through the plugin named Display & Video 360 by Markifact, and notes that changes await the user's approval.